"We have nothing for testing," says the lead of a Claude-based comic-book cataloging app. Yet a teammate keeps a sheet of tricky issue descriptions, and a utility file holds a function that compares predicted titles with correct ones.

Both count toward an eval. Before building one for a Claude app, the `/claude-api build-eval` workflow asks about three pieces: a set of test cases (even an informal spreadsheet), a grader or scoring function, and a harness or script that runs the app over inputs. Whatever exists is used, and only what's missing is built.

Here the sheet supplies cases and the comparison function is a grader, to be wrapped rather than rewritten. The harness is the missing part. The developer states which pieces are reused and which are added before writing anything, and audits the existing cases before deciding how much of them to keep.